Whenever a new AI model is announced, the head of a proteomics group reads the published scores and still can't answer the question her team asks: will it be any better at our methods sections and our data interpretation?

Public benchmark scores say little about one person's own work. Claude Academy's beta course "AI Fluency for Scientists" therefore recommends building a small personal benchmark, meaning a fixed set of five test items drawn from the tasks she cares about. Because the test is repeatable, it measures whether AI is improving at those particular tasks, and when a new model comes out she can tell in minutes whether it handles her work better. Lesson 37, "Build a small benchmark from your own work," takes 7 minutes: Claude drafts the items, she improves them, and she saves the result to run at any time.